**A customer matched the eligibility list and we recorded the result. Why does the user profile need touching at all?**

Because offering zero data retention (ZDR) to an end customer on Claude Platform requires marking them as eligible on their user profile. The match alone isn't enough.

The mark is narrow: it covers only the end customer you checked. Never reuse that user profile for another end customer.

It is also a statement to Anthropic. Marking says that your company established the end customer's eligibility as your terms require. Where your terms require records, it also says that you hold those records, and Anthropic might audit them. For a list match, record the list version's ID, the date, and the result.